Context editing is a Claude developer platform feature that drops old tool results server-side once a conversation gets long. The Building blocks workshop README in `anthropics/cwc-workshops` lists it as in beta, with the identifier `context-management-2025-06-27`. The program `06_memory.py` turns it on in the same request that uses the memory tool, the client-side tool through which Claude views and creates files under `/memories`.